**Can I get the raw Merkle hashes of my Access Transparency log and compute proofs myself?**

Yes, by reading hash tiles. The transparency log (beta) follows the open C2SP tlog-tiles specification, and hash tiles are the building blocks from which tlog-tiles clients calculate proofs on their own. The Compliance API serves them at:

```
GET /v1/compliance/transparency_log/tile/{level}/{index}
```

Don't point a JSON parser at the response. Its content type is `application/octet-stream`, and the body is a run of SHA-256 hashes, 32 bytes each, concatenated in the layout that tlog-tiles defines.